**I'm reading an old tutorial where Claude operates a computer through tools the author never designed. Where did those tools come from?**

Anthropic defined them. On October 22, 2024, Anthropic-defined computer use tools were added to the Claude API, intended for use with the new Claude Sonnet 3.5, an upgraded version of that model released on the API the same day. A tutorial from that period would pair the tools with that upgraded model.

The tools were revised afterward, so the tutorial may be behind. On February 24, 2025, Anthropic released `computer_20250124`, which added commands such as `scroll`, `triple_click` and `wait` and required the `computer-use-2025-01-24` beta header. The same release made the bash and text editor tools independent of computer use.